`modernize-status`, part of the Code Modernization plugin, sets a firm rule for when a built module may be called done. It tells Claude never to use that word until two conditions hold: `verify` has returned the verdict PROVEN, and a person has signed it. The command also instructs Claude, when suggesting the next step, to place `verify` ahead of building another module.